How much rewriting does a move into Google Cloud cost? The lead developer of a fitness-coaching app needs an estimate. The app already sends Claude API requests, parses streamed workout plans, and sets its own `anthropic-beta` headers.

The estimate depends on which Google Cloud offering is chosen. Claude Models on Google Cloud (Google managed), meaning Claude on Google-operated Vertex AI, comes with its own endpoints, request format and feature set, and its client is `AnthropicVertex`.

Claude Models on Google Cloud (Anthropic managed) stays closer to the existing code. Its request bodies, streaming, responses, and `anthropic-version` and `anthropic-beta` headers are those of the Claude API. The URL is the exception: it differs from the Claude API's, and the platform's SDK clients, which are in beta, build it from configuration values such as project and workspace ID. Availability is still set per feature, so the team should check each feature that the app depends on.